Moving a multi-tool workflow into Claude's code calls for a check of two existing settings. On the Claude API, programmatic tool calling (tools invoked from a code execution container, with tool version `code_execution_20260120` or later) does not support tools that use structured outputs, and it does not support turning parallel tool use off. In the request, the values to look for are `strict: true` on any tool meant for programmatic calls and `disable_parallel_tool_use: true`.